`claude_artifact_viewed` is an activity type in the Claude API's compliance activity feed, and it records that an artifact was viewed. The activity carries `claude_artifact_id`, a string that identifies the artifact. It can also carry `claude_artifact_version_id`, the version of the artifact that the user was served, but that field is optional, may be null, and is filled only when the version is known. This request returns only these activities:

```
GET /v1/compliance/activities?activity_types[]=claude_artifact_viewed
```